**Web fetch prompt: connected documents, quotes, comments and page data**

The web fetch prompt in a Cowork task on your computer appears before Claude fetches a link that is only in a connected document whose text is part of your message. It also appears for a link that is only in a quote, a comment, or page data added to your message. Skip all approvals mode fetches any link without asking. This is the latest Claude Desktop's behavior; earlier versions and cloud tasks can differ, not every account has the prompt, and own-model-provider deployments aren't covered.